# Questions about what runs when a Claude Code cloud session starts

**In what order does startup code run?**
The environment's setup script, a Bash script used only in cloud sessions, comes first and runs before Claude Code launches. It is skipped if a cached environment, meaning a saved filesystem snapshot, already exists. SessionStart hooks follow the launch. They run on every session, including resumed ones, in the cloud and locally.

**Can an organization supply hooks of its own?**
Yes. Anthropic-hosted environments run hooks from the organization's server-managed settings, although some sessions, such as Claude Tag sessions, don't receive those settings. Self-hosted environments also run the hooks an operator seeded from `~/.claude/` on the runner host. Hooks in the runner image's managed settings file run too, when that file is one of the managed sources Claude Code applies.

**How does a setup script command get an API key or token?**
Save the key as a network secret for the host being called, then write `with-network-secrets` before the command. Delivery depends on the command honoring `HTTPS_PROXY`, as `curl` and `npm` do, and it covers HTTPS requests to that host. Some hosts are excluded, for example `registry.npmjs.org`.

**Is the prefixed command limited to that one secret?**
No. It can make requests using any of the environment's network secrets and the session's GitHub access, and so can the programs it launches, such as a package's install scripts.

**Does the prefix affect caching?**
It can. A setup script that includes `with-network-secrets` may be executed again for each new session, which can slow startup.